**Delegating one Slack channel's setup without wider control**

An organization may want someone to pick a channel's default model, repositories, instructions, and **How Claude participates** setting, create its access bundle, and manage credentials or plugins in a bundle made for it. The same person can be kept away from workspace pairing, channel rules, the guest channel choice between **Full access** and **Inherit**, scope page settings like **Enable Claude Tag**, appointing managers, and a bundle's repositories, domains, or instructions. Claude Tag offers that split, limited to assigned Slack channels, through the channel manager role.